Changing the backdrop of one Claude Code desktop session, without touching the project's theme, takes the word `session` at the end of a Theme examples command: `/custom-theme <name> session` sets a theme there and `/custom-theme off session` clears it. Without that word the change is project-wide:

```
/custom-theme <name>
/custom-theme off
```

In that case the project's other open sessions pick up or drop the theme at their next turn, provided they have no choice of their own. The plugin accepts a theme's title or its listed name, in upper or lower case.